**Do full shell commands belong in my Agent Skill's checklist lines, arguments and all? It's getting cluttered.**

Anthropic's PDF form filling example keeps them out. The checklist, which Claude copies into its response and ticks off, gives each step a short title plus the script or file involved:

```
Task Progress:
- [ ] Step 1: Analyze the form (run analyze_form.py)
- [ ] Step 2: Create field mapping (edit fields.json)
- [ ] Step 3: Validate mapping (run validate_fields.py)
- [ ] Step 4: Fill the form (run fill_form.py)
- [ ] Step 5: Verify output (run verify_output.py)
```

Complete commands appear underneath, in a detailed section per step:

```markdown
**Step 4: Fill the form**

Run: `python scripts/fill_form.py input.pdf fields.json output.pdf`
```

Move your paths and arguments down into sections like that one and leave just the names in the list.